**Q: I'm drafting the infrastructure request for Enterprise Data Controls on Claude Platform, without using EFS itself. Should a storage bucket be on the list?**

Leave it off. A company that uses only Enterprise Data Controls on Claude Platform doesn't need its own storage bucket. You do still accept the Enterprise Frontier Safeguards (EFS, in beta) terms, because that one set covers both, and you confirm the program requirements when you accept. Your company can't undo the acceptance itself, so learn what getting access changes for your linked organizations beforehand. Once the Claude Console's **Programs** page shows **Configure**, you have access. Adding cloud resources is the next step for companies that use EFS.